**This is driving me nuts. I keep deleting a synced skill's files from my machine and it keeps coming back in Claude Code. What am I missing?**

Deleting the files can't stick: as long as the skill stays enabled on claude.ai, the next sync downloads them again. Remove it at the account level instead:

1. Turn the skill off for your claude.ai account, in the same place you enabled it.
2. Restart Claude Code in your terminal.
3. Run `/skills` and confirm it's gone. Synced skills are grouped under `claude.ai sync`.
4. If it's still listed, wait 10 minutes and restart again.